Copying a Zoom cloud recording to your own storage can fail partway, so the transfer needs a way to try again. The partner-built Zoom plugin in Anthropic's knowledge-work-plugins repository covers this in its Recording Download Pipeline guide by loading the Node.js package `async-retry`:

```javascript
const retry = require('async-retry');
```

The call being repeated is `uploadToS3(file, meetingUuid)`, which streams the file from Zoom into an S3 bucket. The guide passes that call to `retry` inside an async callback, and the function holding this wrapper is named `downloadWithRetry`.